**Context editing and tool calls: two agent checks for Claude Opus 5.6**

Context editing, in beta, can clear old tool results from a conversation. Claude Opus 5.5 is warned beforehand and Claude Opus 5.6 isn't, so verify that the agent saves the results it needs in time. Tool calls are the second item: Claude Opus 5.6 calls server tools and client tools within one response more often than Claude Opus 5.5 does. Applications that use both kinds should review their tool loop.